Changes to CLAUDE.md, the file that Claude Code automatically pulls into context for a new conversation, deserve the same rigor as documentation updates, according to Anthropic's guide "Scaling agentic coding across your organization." The guide labels this practice "Version control like documentation." It advises including CLAUDE.md updates in pull requests when architectural decisions change, when new development patterns emerge or when team conventions evolve.